**Q: We archived a workspace a while ago, but it's still on our telemetry destination's workspace list. Is it stuck there now?**

No, you can still take it off. The Claude API's beta Remove a Telemetry Destination Workspace endpoint accepts archived workspaces as well as active ones. Send the usual request with the destination ID (`tdst_...`) and the archived workspace's ID (`wrkspc_...`):

```
DELETE /v1/organizations/telemetry_destinations/{destination_id}/workspaces/{workspace_id}
```

The ordinary error cases are the ones to watch for. You get a 404 if the workspace isn't on the destination's list, and a 400 if the destination's `workspaces.type` is `all`, because that type of destination has no list.